`tool_result` content on the Claude API is for data only. The block returns the output of a tool that Claude called, and the developer's own instructions should stay out of it. Claude is trained to view instructions in tool results as potentially untrusted third-party content, so including them can lead it to refuse to act or to ask the user for confirmation. Send instructions in a following `user` turn or, on supported models, a mid-conversation system message.